**Reading token totals from a list of Bedrock sessions**

Token consumption for several Claude Managed Agents sessions on Amazon Bedrock can be compared from one listing, since every listed session can report how many tokens it has taken in and generated over all of its turns. Those two totals are named `input_tokens` and `output_tokens`, and a list offers no further breakdown. Anthropic's example shows `{"input_tokens": 0, "output_tokens": 0}`. The object holding them is the `usage` field of each item from the beta List Sessions (Amazon Bedrock) endpoint, and code should allow for it being null.